**Measurement order for a preserved-thinking fix**

The measurement sequence for a Claude API preserved-thinking fix, on models such as Claude Fable 5.2, has three stages:

1. Run the pair diff: `prefix_diff.py` on the two requests where a conversation first breaks.
2. Once that pair is clean, re-run the replay probe on the same slice of test conversations. Compare the share of conversations with a break and the first-break turn against the previous kept state.
3. If a quality eval exists and the change is of a behavior-affecting kind, re-run the eval.